**Pre-launch checklist: conditions attached to Claude PDF requests**

Claude accepts a PDF inline, as base64 data inside a Messages API request, or by reference, as the `file_id` of a file uploaded with the Files API. These checks cover the conditions that depend on that choice, on the endpoint and on the model. Apply the data-handling items only where your application has those requirements.

**1. Which endpoint receives the PDF?** The data-handling eligibility of PDF support names one applicable endpoint, `/v1/messages`. Both the zero data retention (ZDR) status and the HIPAA status are stated for it.

**2. Is ZDR required?** PDF support is ZDR eligible. The status comes with a caveat: restrictions apply to the models designated as Covered Models, so find out whether your model is one of them.

**3. Is HIPAA-eligible processing required?** PDF support is eligible for HIPAA readiness as well, within a narrower boundary. Only PDFs sent inline through the Messages API qualify. A document that goes through the Files API is outside it.

**4. Does the code match the answer to item 3?** Where HIPAA eligibility is needed, search for Python blocks of this shape and replace them with inline PDFs:

```python
{
    "type": "document",
    "source": {"type": "file", "file_id": file_upload.id},
}
```

The Files API suits PDFs that are used repeatedly and avoids encoding overhead, yet those benefits do not change the HIPAA boundary.

**5. Is Microsoft Foundry a target?** Foundry serves PDF support for all models through the Messages API. Any remaining `file_id` references need a Hosted on Anthropic deployment, so verify that type before release.